**From multi-second gaps to a few hundred milliseconds**

Gaps of several seconds shrank to a few hundred milliseconds, Ali Shazal and Matthew Koen reported, when the harness started each tool the moment its arguments were complete. This works because tool arguments stream out of the model like any other tokens, so one call can run while parallel calls or content blocks are still arriving. Prompting the model to put its slowest call first yields the largest gain. Anthropic's "A guide to the anatomy of effective commerce agents" calls this dispatching tools eagerly and notes that it is the Claude Agent SDK's default.